**Compatibility matrix: 0.20.0 features on an older release**

Several features of self-hosted Claude Managed Agents 0.20.0 are missing from older releases. Before redeploying an older release, check each row that applies and act while 0.20.0 is still running.

| Feature used on 0.20.0 | Behavior on the old release | Action |
| --- | --- | --- |
| Session advisor on an agent | Can't start sessions for that agent | Remove the advisor. |
| `multiagent` type `multiagent_20261001`, with subagents | Refuses the sessions or drops the subagents | Change the type to `coordinator`. |
| The same type, no subagents | The type isn't supported | Remove `multiagent`. |
| Async tools | The session's turns can fail | Let the session finish, then archive it. |
| Files API outputs | Can't be served | Download the outputs that you need. |
| `self-hosted-files-2026-12-09` beta | Can be refused | Have clients stop sending it. |
| Scheduled deployments | Don't run until the next upgrade | None required. |

The rows fall on different owners. Advisor and `multiagent` changes are edits to agents, and every agent that has either one needs the edit. Async tools are handled session by session.

The two Files API rows form one ordered task. Stop handing work to agents, let sessions finish, and download the outputs. Clients drop the beta only after the downloads are complete.

Scheduled deployments can stay as they are. Any team that depends on one should plan for the period between the rollback and the next upgrade, when it doesn't run.